`memory_path_conflict_error` and `memory_precondition_failed_error` both arrive with HTTP status `409` from the host-side memory API of Claude Managed Agents (memory stores, public beta), but they report different problems.

| Error | Meaning | Raised by |
| --- | --- | --- |
| `memory_path_conflict_error` | The target `path` already holds a memory | `memories.create`, or a rename through `memories.update` |
| `memory_precondition_failed_error` | The `content_sha256` precondition did not match | `memories.update` |

A memory is one text file in the store, and both methods sit under `client.beta.memory_stores` in the Python SDK.